Authentication for the Claude Managed Agents beta on Amazon Bedrock relies on signing: each request is signed using the AWS credentials of an IAM role. A bearer token that works for Claude in Amazon Bedrock (`bedrock-mantle`) is no substitute, because Claude Managed Agents does not work with it. So that the SDK client signs with the role's credentials, remove the bearer token variable from the environment by unsetting `AWS_BEARER_TOKEN_BEDROCK`.